Some work suits having Claude repeat one prompt until completion: a well-defined project whose success criteria are clear, greenfield (from-scratch) development that comes with automated verification, or any task that is amenable to iterative refinement. These are the cases that one Claude plugin marketplace listing calls ideal for its method. The method is the Ralph Wiggum technique, and the listing belongs to the plugin that implements it, Ralph Loop.